A hook's `if` field can name a shell command, such as `Bash(git push *)`, but a hook written that way doesn't run in the Claude tab of Claude Desktop on 3P. To make it work there, leave out `if`, keep `Bash` as the matcher, and have the hook's script check `tool_input.command` for the command of interest. The tool name that the script sees is `mcp__workspace__bash`.